**When the file given to a plugin command may be missing**

A user might pass a Claude Code plugin command a configuration file that does not exist. To cover that case, the command can run a bash test on its first argument before processing `@$1`:

```markdown
!`test -f $1 && echo "EXISTS" || echo "MISSING"`
```

For a missing file, the command instructs Claude to explain three things: where the file is expected, what format it requires and how to create it. The command-development reference in the plugin-dev plugin (anthropics/claude-plugins-official) calls this pattern File Existence Checks.